Sample code for Zoom Server-to-Server (S2S) OAuth is available in three of Zoom's official repositories: a starter, `server-to-server-oauth-starter-api`; a token sample, `server-to-server-oauth-token`; and a Python sample, `server-to-server-python-sample`. User OAuth is covered by `user-level-oauth-starter`, and `oauth-sample-app` is labelled simply as the OAuth sample. All five are under github.com/zoom and are listed by the `build-zoom-rest-api-app` skill of the partner-built Zoom plugin in anthropics/knowledge-work-plugins.